Pinning and installing a published version, such as `@zoom/react-native-videosdk@2.4.5`, is the first part of the fix when Metro, React Native's bundler, cannot resolve the Zoom Video SDK package because of an unresolved relative link (`../`). Node modules are then reinstalled and Metro is restarted. The 2.4.5 version number is offered as an example. These steps are set out in the "Common Issues" guide of the Zoom plugin for Claude, in the GitHub repository anthropics/knowledge-work-plugins.